**Which Get Skill Version command fits your platform?**

Get Skill Version, which retrieves one version of a skill, can be called in four places: the Claude API at api.anthropic.com, Claude Platform on AWS, Google Cloud (Anthropic managed) and Microsoft Foundry. Every URL ends in `/v1/skills/{skill_id}/versions/{version}`. The base URL and the authentication method are what change, so pick the curl command that matches where you run.

**If you call the Claude API directly,** send your key as a bearer token:

```bash
curl https://api.anthropic.com/v1/skills/$SKILL_ID/versions/$VERSION \
    -H 'anthropic-version: 2026-10-21' \
    -H "Authorization: Bearer $ANTHROPIC_API_KEY"
```

**If you use Claude Platform on AWS,** sign the request with SigV4 using AWS credentials, and pass the session token and workspace ID as headers:

```bash
curl https://aws-external-anthropic.$AWS_REGION.api.aws/v1/skills/$SKILL_ID/versions/$VERSION \
    -H 'anthropic-version: 2026-10-21' \
    --aws-sigv4 "aws:amz:$AWS_REGION:aws-external-anthropic" \
    --user "$AWS_ACCESS_KEY_ID:$AWS_SECRET_ACCESS_KEY" \
    -H "x-amz-security-token: $AWS_SESSION_TOKEN" \
    -H "anthropic-workspace-id: $ANTHROPIC_AWS_WORKSPACE_ID"
```

**If you use Google Cloud (Anthropic managed),** place the project and workspace in the URL and authenticate with an access token from gcloud:

```bash
curl https://claude.googleapis.com/v1/projects/$ANTHROPIC_GOOGLE_CLOUD_PROJECT/locations/global/workspaces/$ANTHROPIC_GOOGLE_CLOUD_WORKSPACE_ID/invoke/v1/skills/$SKILL_ID/versions/$VERSION \
    -H 'anthropic-version: 2026-10-21' \
    -H "Authorization: Bearer $(gcloud auth application-default print-access-token)"
```

**If you use Microsoft Foundry,** put the resource name in the host and the key in an `api-key` header:

```bash
curl https://$ANTHROPIC_FOUNDRY_RESOURCE.services.ai.azure.com/anthropic/v1/skills/$SKILL_ID/versions/$VERSION \
    -H 'anthropic-version: 2026-10-21' \
    -H "api-key: $ANTHROPIC_FOUNDRY_API_KEY"
```

All four commands send `anthropic-version: 2026-10-21`. The Claude API and Google Cloud commands both use `Authorization: Bearer`, but the first carries an API key and the second a gcloud token. Only the AWS command names a region, and only the Foundry command uses `api-key`.